**Q: What does proper teardown look like for the Zoom Meeting SDK in Electron, and is there anything to watch when I push an update?**

Both topics share one step in the Meeting SDK Electron runbook, which ships with the partner-built Zoom plugin in Anthropic's knowledge-work-plugins repository. For cleanup, leave the meeting and release SDK resources cleanly. Also remove listeners and subscriptions during component or app teardown. For upgrades, the runbook says to re-check the quarterly version enforcement windows before release updates. It does not give dates for those windows, so the check has to be repeated each time you prepare a release update.